Billing for Claude Approvals can begin the moment one particular file reaches a GitHub repository's default branch, because that same commit is what switches the feature on. The file is the policy file, stored in the repository's root as `.claude/approvals.yml`. Claude Approvals, the check that tells a pull request who has yet to approve, is activated by committing the policy at that path on the default branch.